Felix, a designer who codes occasionally, wants to change how Claude treats notes from his other sessions and would prefer not to edit a settings file. He types `/config crossSessionInbound=accept`, and Claude Code rejects it.

`crossSessionInbound` is the Claude Code setting that decides whether incoming cross-session messages are delivered (`accept`), held (`hold`) or dropped (`refuse`). The `/config crossSessionInbound=value` shorthand is rejected for this key. Felix should open `/config` and select a value in the row **Messages from your other sessions**. Claude Code writes his choice to his user settings.

The row requires Claude Code v2.1.232 or later. It also doesn't appear while managed settings or the `--settings` flag sets the key, because a user-settings value wouldn't apply then. If Felix can't find the row, those are the things to check.